Seven questions stand between a learner and the completion badge at the end of one Claude Academy course for small businesses. They make up a single final quiz, listed at 5 minutes, that reviews material the course has already covered, including the 4D Framework and AI use policies. The course that ends with this 7-question quiz is AI Fluency for Small Businesses.